To decide how much equity and debt each count in the weighted average cost of capital (WACC), Anthropic's initiating-coverage skill relies on market rather than book values. Equity E is share price times shares outstanding, debt D is total debt (at book value when the bonds are not traded), and their sum is V. The weights are E/V and D/V; in the illustrative case, $5,000M of equity and $500M of debt give 90.9% and 9.1% of $5,500M. Task 3 (Valuation Analysis) in the anthropics/financial-services equity-research plugin calls this step "Determine Capital Structure".